The Claude Tag admin page at `claude.ai/admin-settings/claude-tag` holds every setting needed to limit Claude to Slack channels free of protected health information (PHI), which requires an Enterprise plan. An Owner works through five steps:

1. Turn Claude off everywhere by default.
2. Reset workspaces and channels that have their own setting.
3. Turn Claude on only in channels approved as PHI-free.
4. Turn off direct messages.
5. Block channel names that signal PHI.

Workspace and channel settings are on the **Channels** tab under **Claude's access**.